Priya leads a small web team that uses Claude Code with the hookify plugin. She wants help writing a rule that catches a bad habit, and she wonders which requests bring up the guidance on rule syntax.

That guidance is a skill named writing-hookify-rules, version 0.1.0. It ships inside the hookify plugin in Anthropic's claude-plugins-official repository on GitHub. Its description lists the requests it is meant for: when a user asks to "create a hookify rule", "write a hook rule", "configure hookify" or "add a hookify rule". It also applies when someone needs guidance on hookify rule syntax and patterns.

A request from Priya such as "add a hookify rule for console.log" matches that description. The skill covers the rule file format, the frontmatter fields, message writing and the event types.